**Q: A colleague told me that Grafana 13 turns off the old `/api/` routes, so our scripts will break. True?**

No. According to the grafana-api skill reference in Anthropic's claude-tag-plugins repository, Grafana 13 starts flagging the `/api/` routes as legacy, but they are not being disabled and remain fully operative. The endpoints in that reference work on current Grafana Cloud and on self-hosted instances. The favored replacements are Kubernetes-style resource APIs, which live under `/apis/<group>.grafana.app/...`. The same reference explains that Grafana's API grew organically, so its paths aren't consistently versioned, and most of them still sit under `/api/`.